**Q: In the SEP-1686 SDK sketch, which wins: the direct response or the polled task result?**

Whichever succeeds first. In the non-normative TypeScript pseudocode of SEP-1686 (Tasks, the MCP proposal created 2025-10-20, written against the v1 SDKs), `PendingRequest` is a request that resolves either directly or by polling a task. Its `result()` method works like this:

```typescript
if (!onTaskStatus || !this.taskId) {
  return await result;
}

return Promise.any([
  result,
  (async () => {
    await this.protocol.waitForTask(this.taskId);
    return await taskHandler(this.taskId);
  })(),
]);
```

With no `onTaskStatus` listener or no task ID, it simply blocks for the direct result. Otherwise `Promise.any` races two branches. The second waits for a `notifications/tasks/created` notification carrying the task ID and then runs `taskHandler`, which does the polling. If all branches fail, a failure is returned. The sketch illustrates the experimental tasks feature of the `2025-11-25` specification.